How much history can one conversation hold before the server gives up on it? A museum's digital team asks this about an agent that catalogs donated collections for weeks in a single thread on self-hosted Claude Managed Agents. Their settings file contains no such number.

The relevant setting is `limits.max_event_read_bytes` (environment variable `CMA_LIMITS__MAX_EVENT_READ_BYTES`). It is the most bytes of one thread's events that the server reads into memory. If a turn reads a thread larger than that, the session ends, and this can be permanent. The default is `0`, which does not switch the limit off: the server derives the value from the container's memory limit. To learn the number in effect, the team finds the `event read limit` line in the server's startup log. Raising only this setting can make the server run out of memory, so longer sessions call for a higher memory limit.